The rubric was met, the work needs another pass, the iteration cap was hit, the rubric did not fit the task, or the user interrupted: a client handling outcomes (rubric-graded tasks) in Claude Managed Agents (beta) must cover those five cases. Each has its own string, shown in this Python mapping, and the string arrives in the `result` field of `span.outcome_evaluation_end`.

```python
LABELS = {
    "satisfied": "rubric met",
    "needs_revision": "another iteration",
    "max_iterations_reached": "cap hit",
    "failed": "rubric does not match task",
    "interrupted": "user.interrupt received",
}
```